`store.credentials_encryption_key` is the key that a self-hosted Claude Managed Agents server with `store.backend: postgres` uses to encrypt stored credentials in the database. Its value is 32 random bytes in base64. The setting is environment only: it is passed as `CMA_STORE__CREDENTIALS_ENCRYPTION_KEY`, and the server doesn't start if it appears in the settings file. The Docker Compose and Kubernetes installs set it. A server without the key doesn't start, unless `store.allow_unencrypted_credentials` is `true`.